**Uncompressed requests that outgrow their files (Inference hooks)**

Anthropic applies no compression to the requests it sends to a Claude Enterprise organization's AI security server. How big an upload request gets depends on whether the file's bytes ride along. Without them it stays small. With them it runs roughly one third over the size of the file, which puts a file at the default 30 MiB limit near 40 MiB on the wire. That figure describes a file frame with content, the request that Inference hooks file checks (beta) send for an upload.